The text, its hash, its size and its file path disappear from the snapshot, while the record of who acted and when remains. That is the effect of redacting a memory version, a historical snapshot in a Claude Managed Agents memory store (public beta). By field name, the cleared values are `content`, `content_sha256`, `content_size_bytes` and `path`, and nothing else is removed. Afterward the version also carries `redacted_at` and `redacted_by`. The Python SDK call is `memory_versions.redact`:

```python
client.beta.memory_stores.memory_versions.redact(version_id, memory_store_id=store.id)
```